**What exactly would I type to make Claude rehearse on my knowledge base, and where in the prompt does it belong?**

Put it at the very end, after the knowledge base entries and the reply format. Anthropic's IT support prompt, which grounds Claude in a fixed set of articles, closes this way:

```text
<response>
  <kb_entry>Knowledge base entry used</kb_entry>
  <answer>Your response</answer>
</response> Write some test questions for yourself and answer them using the knowledge base, just to make sure you understand how to use the knowledge base properly.
```

The purpose is to confirm that Claude understands how to use the entries. The sample reply in that example contains two test scenarios, one about a forgotten password and one about working from home, and each is answered inside the required `<response>` structure.